The `/claim-chart` skill in Anthropic's claude-for-legal repository requires a conclusion line that reads *"This skill does not conclude."* The line then lists the elements that are mapped or supported, the elements needing evidence or in a gap state, and the elements that are construction-dependent (patent mode) or disputed (civil mode), and it says attorney judgment is required. The skill also states that every pin cite, case, column/line and deposition page:line must be verified against the original material cited.